The `ant` CLI is the tool that `/claude-api managed-agents-secure` uses to read an agent. That subcommand, from the `claude-api` skill bundled with Claude Code, compares a Claude Managed Agents (beta) agent's settings with the guide "Secure your Managed Agents deployment". Because of this dependency, set up `ant` first, and set it up for the workspace that the agent belongs to. The CLI quickstart shows the setup. Claude Code itself also needs to be current, which `claude update` takes care of.